The `root-cause-capa` skill in Anthropic's claude-for-manufacturing plugin blocks when a nonconformance report (NCR) arrives without a cited requirement, and it points back to `ncr-writeup`, the skill that emits the report. This is how the plugin's NCR contract enforces its rule structurally: "An NCR without a cited requirement is not an NCR." The report has to name the specific dimension, spec, standard clause or customer requirement that was violated.